The discovery document for signing in with Claude (beta) lists the service's endpoints and supported values. It is served at `https://identity.anthropic.com/users/.well-known/openid-configuration`. Two of its fields are:

```
issuer:   https://identity.anthropic.com/users
jwks_uri: https://identity.anthropic.com/users/jwks.json
```

The `jwks_uri` field points to the keys that sign ID tokens. An app should fetch the keys from that address and should not hardcode them.